An engineering manager planning her team's first public Zoom app asks what usually gets submissions sent back, so the sprint can cover those points first. According to the Zoom plugin's Marketplace Publishing & ISV Guide, six reasons for rejection from the Zoom App Marketplace are common, and it pairs each with advice:

1. **Excessive scopes**: request only the permissions the app needs.
2. **Missing deauthorization handling**: the app must handle `app_deauthorized`, the webhook event for an uninstall.
3. **Broken OAuth flow**: test the authorization flow thoroughly.
4. **Poor error messages**: make them user-friendly.
5. **Privacy policy issues**: the policy must cover Zoom data usage.
6. **Non-functional features**: all advertised features must work.

She can turn each line into a ticket and close all six before the app is submitted for review.